**Reusing an existing Python dispatch loop for late-defined tools**

Code that already reads `block.name` and `block.input` from `tool_use` blocks can read calls to a tool defined after the conversation began, since `claude-opus-5-6` calls it the same way it calls declared tools. The change is on the request side. With the Anthropic Python SDK, leave one or more non-deferred tools in `tools`, place the new definition in a system message, and send it through `client.beta.messages.create` with the `inline-tools-2026-09-15` beta.

```python
client = anthropic.Anthropic()

response = client.beta.messages.create(
    model="claude-opus-5-6",
    max_tokens=1024,
    betas=["inline-tools-2026-09-15"],
    tools=[
        {
            "name": "get_weather",
            "description": "Get the current weather for a location.",
            "input_schema": {
                "type": "object",
                "properties": {"location": {"type": "string"}},
                "required": ["location"],
            },
        },
    ],
    messages=[
        {"role": "user", "content": "Is part A-113 in stock?"},
        {
            "role": "system",
            "content": [
                {
                    "type": "tool_addition",
                    "tool": {
                        "type": "tool_definition",
                        "definition": {
                            "name": "check_stock",
                            "description": "Return the stock level for a part.",
                            "input_schema": {
                                "type": "object",
                                "properties": {"part": {"type": "string"}},
                                "required": ["part"],
                            },
                        },
                    },
                },
            ],
        },
    ],
)

for block in response.content:
    if block.type == "tool_use":
        print(block.name, block.input)
```